Running a second browser task does not require a second driver. After a run finishes, the tool runner in Anthropic's Python and TypeScript SDKs leaves the browser toolset (beta) open, so the driver instance, the object that operates the browser, is available for further runs. You close it at the end. This TypeScript sketch uses the invented class `ExampleBrowser` and an `Anthropic` client called `client`:

```typescript
const browser = new ExampleBrowser(); // made-up provider class
try {
  for (const content of ["Read example.com.", "Tell me the heading of example.com."]) {
    const runner = client.beta.messages.toolRunner({
      model: "claude-opus-5-6",
      max_tokens: 1024,
      tools: [browser],
      messages: [{ role: "user", content }]
    });
    for await (const message of runner) {
      console.log(message);
    }
  }
} finally {
  await browser.close();
}
```